**Q: I got "Claude Code on Windows requires either Git for Windows (for bash) or PowerShell." I always understood Git for Windows was mandatory. Is this just telling me to install it?**

Git for Windows is optional. When Git Bash, the Bash shell that ships with Git for Windows, isn't present, Claude Code uses its PowerShell tool. This error therefore says more than "Git is missing": Claude Code found neither shell. Supplying either one addresses it, so you can install PowerShell 7 or Git for Windows. If Git is already on the machine and Claude Code isn't detecting it, set `CLAUDE_CODE_GIT_BASH_PATH` to that installation's `bin\bash.exe`.